**Exit status 1 after a key change**

A scheduled job at a recipe-planning startup suddenly turns red. It runs a pinned version of `axt-verify`, which now exits with status `1`, and nobody touched the configuration.

The tool verifies the Access Transparency transparency log (beta), Anthropic's signed append-only record of Access Transparency events. One cause to check is a switch date, the day a new key replaces the ECDSA signing key. Each release carries its own built-in keys and fetches none from the API. A release lacking the key currently in use fails with status `1`, and the failure goes away once the matching release runs.

Anthropic publishes that release on the switch date, so the upgrade belongs on that day. Teams with a custom verifier work to an earlier deadline: they add the new fingerprint and its switch date beforehand.